`fs.writeFileSync` needs a path and a buffer before an output file from a Claude Managed Agents (beta) session can be stored on disk. The path comes from the file's ID, never from the untrusted `f.filename`. The buffer comes from `Buffer.from(await resp.arrayBuffer())`, and `resp` is the response to the TypeScript SDK call `client.beta.files.download(f.id)`, made for a downloadable listed file `f`.

```typescript
import fs from "fs";

const outDir = `session_files/${session.id}`;
fs.mkdirSync(outDir, { recursive: true });

const resp = await client.beta.files.download(f.id);
fs.writeFileSync(`${outDir}/${f.id}`, Buffer.from(await resp.arrayBuffer()));
```